**Q: I'm firing off a dozen tasks from agent view and want them all in plan mode on Opus with high effort. Any way to set that once?**

Pass the defaults as flags when you open agent view, Claude Code's research-preview screen for background sessions. `claude agents` accepts any of `--permission-mode`, `--model`, `--effort`, and `--agent`, and they become the defaults for every session you dispatch from that view:

```bash
claude agents --permission-mode plan --model opus --effort high
```

Here `--effort` takes the same values as the top-level `--effort` flag, including `ultracode`. To start sessions in ultracode, run `claude agents --effort ultracode` from your shell, because the dispatch input inside agent view doesn't accept `/effort ultracode`. The `--agent` flag picks the subagent used when a prompt doesn't name one.